Bug reports about missing search results keep reaching the internal tools developer at a chess-training site, and she wants a quick way to triage them. The site's Claude Enterprise organization uses a customer-managed encryption key (CMEK), an encryption key that the company controls.

She asks two questions about each missing chat or project file. First, was it added on the day the key was added? Second, if the key was added before December 10, 2026, was the item added between key setup and that date? Content in either group might be missing from search until it's next updated, so updating the item is the fix.

A third check catches a different cause. If the item is a Cowork session in the cloud, it isn't indexed at all, and search matches only its title.